A result response in the Model Context Protocol (MCP) specification 2026-07-28 is the reply sent when an operation completes successfully. It MUST repeat the ID of the request it corresponds to and MUST include a `result` field. The `result` MAY follow any JSON object structure, with one requirement: it MUST contain a `resultType` field indicating the type of the result.

```typescript
{
  jsonrpc: "2.0";
  id: string | number;
  result: {
    resultType: string;
    [key: string]: unknown;
  };
}
```